Some customers of a landing-page service for accountants arrive with a brand book, while others have no idea what they want. Both groups currently receive the same warm, off-white page with serif headings, because that is the persistent default style of Claude Opus 4.8, the model that the service calls through the Claude API.

Two prompting techniques reliably move Claude Opus 4.8 away from that default, and each suits one group:

1. **Specify a concrete alternative.** For the customer with a brand book, put the colors, type and layout into the prompt. The model follows explicit specs precisely.
2. **Have the model propose options before building.** For the undecided customer, ask for several visual directions first and implement only the chosen one. This breaks the default and puts the user in control.

A vague request such as "make it clean and minimal" tends only to shift the model to another fixed palette.